Because marked-up contract edits exist to move a negotiation forward rather than to rewrite the document, the right edit is the smallest one that still gets the team to its playbook position. That is the default Claude is given when proposing changes to an NDA, with the tiebreaker "When in doubt, smaller." The instruction to edit at the smallest possible granularity comes from nda-review, a skill in the commercial-legal plugin that Anthropic publishes in its anthropics/claude-for-legal repository on GitHub.